An agent working through the issue-to-PR cookbook for Claude Managed Agents (`CMA_orchestrate_issue_to_pr.py`) operates in a self-contained mock of a maintainer's workflow, so the `gh` subcommands relevant to that workflow are faked. Their state is kept in `.gh-state/`, where it persists. The faking is done by a bash script named `gh-mock`, which ships in the orchestrate example data directory of the anthropics/claude-cookbooks repository on GitHub.